# Note to a new teammate on our Ruby log parser

Welcome. You asked why the `tags` field in our Claude schema looks so roundabout. We parse log lines with structured outputs on the Claude API, which makes Claude's JSON follow a schema we supply. Keep in mind that some rules and limits differ on Claude 5.5 and earlier models.

Log tags are arbitrary, so a map was the obvious type. The Ruby SDK raises an error for a map, dictionary, or record type, because such a type names no keys. The Java SDK does the same.

Our Python colleagues got no such error. Their SDK sends a `dict` field as an object with empty `properties`, which leaves `{}` as the only thing Claude can return. A `z.record()` field in TypeScript meets the same fate. When they know the keys, they switch to a nested Pydantic model or `z.object()`.

We never know the tag names ahead of time, so each tag is an array item:

```json
{
  "type": "array",
  "items": {
    "type": "object",
    "properties": {
      "key": { "type": "string" },
      "value": { "type": "string" }
    },
    "required": ["key", "value"],
    "additionalProperties": false
  }
}
```

One habit to adopt when you touch the parser: fetch `key` and `value` by name. Since both are required, JSON outputs do keep them in the order given in `properties`. That ordering doesn't extend further, though. If someone adds an optional property, most schemas let it turn up in any position. If we reuse this shape as the input of a tool with `strict: true`, the properties can come in any order at all.